**Q: My understanding is that creating a matter in the privacy-legal plugin doesn't make it the active one, and I still have to switch. True? And what gets written once intake is done?**

True. The matter-workspace skill in Anthropic's claude-for-legal repository tells Claude not to auto-switch to a newly created matter. Claude is instead to ask whether the user wants to switch now, offering this command with the matter's slug, its short identifier:

```
/privacy-legal:matter-workspace switch <slug>
```

Before that question, the `new` subcommand produces three files in `matters/<slug>/`. It writes `matter.md` from a template, seeds `history.md` with a single "Opened" entry, and creates an empty `notes.md`.